**Two abilities arrive switched on, one has to be requested**

Handing tasks to other agents and writing programs that run many agents in the background are both available without extra configuration in the Claude Managed Agents beta, while consulting a model for advice is off until you enable it. Those abilities map to `subagents`, `workflows` and `advisor`, the independent settings of an agent whose `multiagent.type` is `"multiagent_20261001"`. Delegation through `subagents` covers the agents you list as well as ones the agent defines itself. Changing one setting leaves the other two as they are. This type isn't offered on Amazon Bedrock, where only `coordinator` is accepted and advisor models are unavailable.